**Q: Beginner here, sorry if this is obvious. If I want to handle a refused Claude API request myself and try a different model, what does my program actually have to do?**

Your program has two jobs. First, it detects the refusal: your own code recognizes that the request was refused. Second, it sends the request to a second model. In this approach the logic lives in your application, which separates it from server-side fallback, where the switch to another model happens on the server. After the retry, the conversation continues with the second model. Claude Platform has an example named "Retrying a refused request on another model" that shows the pattern with a sample and its result.